# Worked example: three failed `/model` commands in Claude Code

A developer on the Anthropic API wants to change models in a Claude Code CLI session.

**First attempt: a display name.** She types `/model Sonnet 5`. A name with spaces can't be a model ID, and `/model <name>` answers such names with the `Model '...' not found` message.

**Second attempt: a guessed ID.**

```text
/model claude-opus-9
Model 'claude-opus-9' not found
```

This name isn't a model alias or another spelling that Claude Code accepts locally, so Claude Code checked it with a minimal API request and couldn't confirm that the model exists. The error usually relays the endpoint's answer. She can run `/model` with no argument and choose from her account's models, or, being on the Anthropic API, use an alias such as `sonnet`.

A colleague on a provider with provider-specific model IDs might see `Try '...' instead` added, naming that provider's ID for a fallback model. He should compare any full ID he typed with his provider's model catalog, since the Anthropic API can carry a newly launched model before his provider or region does.

**Third attempt: a corrected full ID at a bad moment.**

```text
API error: 429 <the server's explanation> · model not changed
```

Here the API refused the verification request for a reason without a dedicated message, in this case a rate limit. A server error takes the same form, and so does a switch requested by a connected app. The middle of the line holds the HTTP status and the server's own words, and her session is still on its current model. She acts on that explanation: for a rate limit or a 5xx status, that means waiting and picking the model again. Refusals such as "Model not found" and "Model is restricted by your organization's settings" use their own wording.